**Q: I typed about a dozen `@` references in a Claude Code prompt, but my OpenTelemetry backend shows fewer `at_mention` events. Is the exporter dropping data?**

Not necessarily. Claude Code logs the `claude_code.at_mention` event when it resolves an `@`-mention in a prompt, but some mentions never produce one. When handling a mention exits early, Claude Code returns without logging anything. Early exits include:

* a permission denial
* a file that is oversized
* a PDF reference attachment
* a directory listing that fails

So a gap between the number of `@` symbols typed and the number of `claude_code.at_mention` events can be normal behavior. Treat the event count as a record of logged resolutions, and don't read it as an exact tally of every mention a user wrote.